**I want sessions to make cloud calls with the Agent Proxy's own cloud identity. What has to be in place first?**

Do two things before sessions use the cloud identity of Claude Code's self-hosted Agent Proxy (public beta). First, look at that identity's entry in the secrets file and keep secret stores and other risky hosts out of it. Second, turn on blocks on dangerous cloud calls with this environment variable:

`SELF_HOSTED_AGENT_PROXY_BLOCK_DANGEROUS_CLOUD_CALLS`

Those blocks are best-effort, so don't count on them alone. The identity's rights still need limiting so that sessions have no route to the machines, disks, snapshots, VM images, or secrets of the proxy, other runners, or the orchestrator.